Same code, same company, different outcome: an invitation-only Claude capability works in a drone mapping team's original Anthropic organization but not after the developer points the app at Claude Models on Google Cloud (Anthropic managed).

Setup for this platform creates a new Anthropic organization for the Google Cloud project, separate from any organization that the company already has, including a Claude Enterprise organization. Some beta features are open only to selected organizations, and for those, the organization that setup created needs its own access. Admission of the original organization doesn't make the feature usable in the new one.

The developer holds the rollout until the new organization has access. He also confirms that the platform supports the feature, and if it appears in neither the supported nor the unsupported lists, he asks his Anthropic account representative whether it's available.